**How a Claude Code guard detects repeated calls and settings writes**

Detecting that a mod repeats a call, or writes a settings file or a listed mod, and deciding whether the plain permission prompt holds, takes four calls on the hook object `$`: `tool.check`, `fs.stat`, `fs.list` and `env.get`. Supporting `forceHotReloadPrompt` takes five more: `ui.ask`, `store.get`, `store.set`, `fs.read` and `fs.write`. The list is completed by `settings.read`, `session.info` and `ui.log`, the last writing the debug log and the single notice line a person sees. The plugin making these calls is Claude Code's sec-default mod, which also skips to the `append` tier through `next.to`, a move reserved for plugins in a managed tier.